Finding a plugin that fits a task and installing one are handled by different commands in the Salesforce Development plugin. The search for a matching uninstalled plugin, along with on-demand org feature detection and ranked suggestions on what to do next across a six-stage journey, belongs to `/discover`. Confirming and installing a single uninstalled plugin-catalog entry, never more than one, or recording that it was explicitly declined, is the job of `/plugin-install`.